**Q: My Claude Managed Agent has `web_search` and `web_fetch` switched on, but both come back with nothing. The environment is on `limited` networking. I thought that setting only affected shell commands in the sandbox.**

It affects the web tools too. Under `limited` networking, `web_search` and `web_fetch` are restricted to the hosts in the environment's `allowed_hosts`. When `allowed_hosts` lists no hosts, those tools return no page or search result, even though they are set to `enabled: true`.

Add the sites the agent must reach to `allowed_hosts`. Listing a host there also opens it to the sandbox, so include only what the job needs. If the agent has to reach hosts that you can't list in advance, that is the case `unrestricted` networking exists for.